If an HTTPS git clone is refused in a self-hosted Claude Code session, check whether anything allows the host. Behind the self-hosted Agent Proxy, a public beta proxy in your own network, requests to a host are refused when no Claude Tag bundle (a named set of access) and no directly added connector or domain allows it. Clones that use Anthropic-managed git are exempt from this rule, and so are requests to the Anthropic hosts allowed by default.